**Q: Our admins push managed policy settings. Can my code override them by setting the same key as an option in the TypeScript Agent SDK?**

Generally it can't. When a managed policy setting and a programmatic option (one you set in code) target the same key, the Claude Agent SDK for TypeScript applies the managed value. There are exceptions, and one is an `effortLevel` passed to `applyFlagSettings()`.

This differs from how code relates to the ordinary settings files. For most single values, Claude Code takes what you pass in `settings` over the local, project and user files. If an option you set in code seems to be ignored, check whether a managed policy setting defines that same key.